Symptoms to watch for after permitting a host in a Claude Tag Bundle: a client certificate no longer works, a pinned certificate check fails, or an `Authorization` header that Claude added never arrives. The header removal is limited to some Anthropic and GitHub hosts, for example `ghcr.io`. The certificate failures come from decryption of requests to the permitted hosts. Both behaviors trace to Agent Proxy acting on hosts named in an allow entry, a rule created with the Claude Tag API (beta, Claude Enterprise organizations only).